**Why an April 28 PayPal sale can reach the bank on May 2**

A sale taken through PayPal on April 28 may not be deposited until May 2, because PayPal sends payouts in batches. The day of the sale and the day of the bank entry can therefore differ, even across a month boundary. The settlements reference of the month-end-prep skill, part of Anthropic's Small Business plugin, uses this example to explain its rule: match PayPal records to QuickBooks bank entries by deposit date, not by transaction date.